Priya works on Anthropic's DevRel team and has a hook setup she wants to share, but her folder has no write-up yet and she does not want to design a layout from scratch.

The anthropics/claude-code-playground repository on GitHub, a collection of Claude Code setups, skills and demos maintained by Anthropic DevRel, keeps a ready-made README template at `_template/README.md`. Its opening comment gives the procedure. Priya copies the file into her entry's folder under the name README.md, fills in every section and deletes the comments. Before she opens a pull request, she works through PREFLIGHT.md.

People outside the company are in a different position. The repository is not accepting outside contributions yet, and issues and pull requests from outside Anthropic may be closed without review.